**Compliance API lists our local sessions fine, but fetching messages gives a 503. We use our own encryption keys. Are transcripts unsupported for us?**

They are supported. Organizations with customer-managed encryption keys get local session transcripts (sessions run on users' machines) from the Compliance API in the usual way.

Your symptoms match what happens while the key cannot be used. During that time the messages endpoint answers with 503 Service Unavailable in place of transcript content, while session metadata continues to be listed. That explains why listing succeeds and reading the messages fails. Check first whether your customer-managed key is currently usable, because transcript content is withheld for as long as it isn't.